A break, in Claude API preserved-thinking measurement, is counted from new dropped thinking blocks per conversation. It is not the number of `input_transformations` entries per request, the response entries that report dropped blocks under `drop_block`. A block that fails once keeps failing on each later request that replays it. In a ten-turn conversation with one edit at turn 3, entries show up on eight responses, yet the conversation has exactly one break.